Because a teacher may answer without reading the nearby chat text, Claude is told to put the whole choice inside one question: "Should I build a full classroom-ready packet (lesson plan + student materials, as editable, printable documents), or do you want to see a quick draft first?" The teacher picks "Go ahead and build it" or "Quick draft first". A structured question tool carries the question if the conversation has one, and chat carries it if not. Anthropic's `k12-lesson-plan-creation` skill calls this the draft offer and defines it in Step 4.